**A project tag value that looks perfectly normal on screen isn't accepted by the Claude Admin API. It's short and has no stray spaces. What else could be wrong?**

Look for characters you can't see. Project tag values (a beta feature of the Admin API) can't contain control characters, including tabs and line breaks, or invisible characters. A zero-width space copied in from a web page or document is enough to make the value invalid.

Emoji are the other suspect. A combined emoji, built from several emoji linked by joiners, displays as one symbol, but those joiners are invisible characters and aren't allowed. Print the string's code points to find the offender, strip or replace it, and send the value again.